A platform engineer is putting a tool server behind an ordinary load balancer and wants to know whether every message can now be handled alone, with no shared context at all. For the Model Context Protocol (MCP), the answer in SEP-2575, "Make MCP Stateless" (created 2025-06-18, status Final), is "not entirely." The proposal makes MCP stateless by default.

The exception is SSE (Server-Sent Events) streams, both client-initiated and server-initiated. Depending on how "request" is interpreted, these tend to carry multiple requests within the context of one stream. Two limits contain that complexity: each stream is constrained to a single HTTP request, and using a stream is optional. The engineer takes on stream complexity only where the situation requires it. SEP-2575 is a historical record, so exact requirements come from the current MCP specification.